Priya has just inherited an internal admin tool from a colleague who left. The tool calls several Claude API URLs that begin with `/v1/organizations/tunnels`, and before she extends it she wants to know whether any of those calls are still current.

None of them are. These URLs are the MCP Tunnels endpoints in the beta organization part of the Claude API reference, and all nine carry the label Deprecated. Five deal with tunnels and their tokens: List Tunnels, Get Tunnel, Archive Tunnel, Reveal Tunnel Token and Rotate Tunnel Token. The remaining four deal with tunnel certificates: Create, List, Get and Archive Tunnel Certificate.

To audit the tool, Priya can search its code for the prefix `/v1/organizations/tunnels`. Any call she finds to one of those nine operations targets a deprecated endpoint, whether it reads data with GET or uses POST.